**The `servers/*` methods**

The `servers/*` methods of the MCP Inspector CLI client work on the catalog of named servers without connecting to anything.

- `servers/list` reads the catalog and needs no companion flags.
- `servers/show` reads one entry and requires `--server`.
- `servers/add` writes an entry and requires `--server` plus a positional target or `--server-url`.
- `servers/edit` requires `--server` plus what to change.
- `servers/remove` requires `--server`.